An evening agent job set for 8:00 PM in New York stays at 8:00 PM on the local clock after the switch between EST and EDT, with no edit to its schedule. In the Claude Managed Agents beta, a scheduled deployment (an agent run on a recurring cron schedule) gets this result from `"0 20 * * *"` paired with `America/New_York`. The behavior comes from literal wall-clock matching, the way these deployments treat daylight saving time.